**Worked example: drawing a participant over a background on a HiDPI screen**

Suppose a Zoom app uses immersive mode, the Layers API view that replaces the gallery with a custom layout, and needs to show one participant over a background on a Retina display. The Zoom plugin's immersive-mode example, in anthropics/knowledge-work-plugins, supplies the pattern for Retina/HiDPI displays, which is to multiply coordinates by `window.devicePixelRatio`.

```javascript
const dpr = window.devicePixelRatio || 1;

await zoomSdk.drawParticipant({
  participantUUID: uuid,
  x: 100 * dpr,
  y: 100 * dpr,
  width: 640 * dpr,
  height: 480 * dpr,
  zIndex: 1
});
```

If the ratio is 2, this call passes `x` and `y` as 200, `width` as 1280 and `height` as 960. If `window.devicePixelRatio` has no value, the `|| 1` fallback leaves the numbers at 100, 100, 640 and 480. In both cases `zIndex` remains 1. It controls stacking order (higher is on top) and is not multiplied by `dpr`. A value of 1 also fits the plugin's performance tip to keep `zIndex` low, within 0-10.

The background follows two more of the plugin's tips: pre-render complex backgrounds to a canvas, and keep `drawImage` calls to a minimum by batching updates. Its podcast example does this by painting a gradient and a title onto a 1280 by 720 canvas, then sending the result in one call:

```javascript
const imageData = ctx.getImageData(0, 0, 1280, 720);
await zoomSdk.drawImage({
  imageData,
  x: 0, y: 0, zIndex: 0
});
```

Once the participant or the image is no longer needed, the plugin advises clearing it, because removing unused elements frees resources.